Two designers compare notes after asking Claude in Slack to mention a copywriter named Ravi, who belongs to neither of their channels. Ravi answered the first designer within minutes and says he never saw anything from the second. The first channel is public and the second is private.

The difference comes from Slack's delivery rules. When Claude Tag (Claude tagged in from Slack) mentions someone who isn't in the channel, Slack handles the mention as it handles any message posted by an app. In a public channel, the person is notified in their Activity view even though they haven't joined. In a private channel, the person isn't notified and can't see the message until someone invites them. Since Claude can't add people to a channel, the second designer needs to invite Ravi.